**Design note: keeping Agent Skills effective in long sessions**

*Problem.* Our agent compacts context: as the context window fills, older messages get truncated or summarized. An activated skill's instructions arrive as conversation content and would be pruned along with everything else. They are durable behavioral guidance meant to last for the session. If they disappear mid-conversation, nothing visibly fails. The model keeps going without the skill's specialized instructions, and performance degrades silently.

*Decision.* Skill content is exempt from pruning.

*Mechanisms considered.* Two approaches are common.

1. Mark the outputs of the skill tool as protected, so the pruning algorithm skips them.
2. Have the dedicated activation tool wrap its result in structured tags, for example `<skill_content name="pdf-processing">`, and let the compaction step find and preserve anything so tagged.

We prefer the second because the tags do additional work. Besides letting the harness (the agent code around the model) identify skill content during compaction, they give the model a clear boundary between skill instructions and other conversation content, and the wrapper can surface bundled resources to the model without eagerly loading them.

*Deferred.* Subagent delegation is an optional, advanced pattern that only some clients support. The skill's instructions are not injected into the main conversation at all. A separate subagent session receives them, performs the task, and hands back a summary of what it did. The pattern is useful when a skill's workflow is complex enough to benefit from its own focused session, and we will revisit it if such a skill appears.